Subtext, a session replay connector in the Claude marketplace, supplies session tools that an agent calls directly. With them the agent can open a session, jump to a moment, and inspect and compare state. The Subtext listing claims that the tools are purpose-built so that agents traverse dense session data efficiently, using fewer tokens than pointing a general agent at raw replay.